# Design note: lasting commitments in an Enterprise Frontier Safeguards rollout

This note lists what a team commits to when adopting Enterprise Frontier Safeguards (EFS, in beta) on Claude Models on Google Cloud (Anthropic managed).

**The PHI record.** Accepting the terms is half of getting access. Anthropic also needs a record that the organization doesn't process protected health information (PHI), supplied by following the Verification Portal's prompts or, when the portal doesn't ask, added by the Anthropic account team. With that record in place, HIPAA readiness is ruled out for the organization.

**The bucket.** After a workspace begins using your Cloud Storage bucket, the bucket belongs with that organization and its storage destination can no longer be deleted. A later move to another bucket starts with a conversation with the account team.

**The key.** A customer-managed key is chosen under **Encryption key** before the workspace is saved or created. The attachment is permanent, so the limitations of customer-managed keys should be read before that point.

**The audit gap.** Several of these settings live on the Claude Console's Data retention page, and Cloud Audit Logs doesn't capture everything done there. It omits:

- changes to storage destinations
- changes to the policy for new workspaces
- changes to a workspace's storage, key, or Anthropic Human Review

Selecting a bucket or attaching a key for a workspace therefore leaves no entry in Cloud Audit Logs, even though both choices last.

**The response window.** Under EFS, your own reviewers handle the Safety Cases that Anthropic sends. They have 7 days to respond, counted from the moment Anthropic sends the case, so the rollout has to include monitoring of the bucket.